**No thinking token budget on Claude Opus 5**

A developer sending API requests to Claude Opus 5 has no number of thinking tokens to choose, and does not need to switch thinking on, since it is already active by default. The model itself makes the call about whether a request needs step-by-step reasoning before the answer and about how far that reasoning should go. This dynamic behavior is called adaptive thinking.